**What should I ask our PKI team to produce? We supply the server certificate for a Claude Enterprise MCP tunnel and its CA is being replaced.**

Ask for a self-signed root certificate authority (CA), created in your own certificate system. With a supplied server certificate, making the replacement CA is your side's job. The request should cover these points:

- The CA is a self-signed root.
- It is dedicated to the tunnel and used for nothing else.
- It meets all of the tunnel's CA certificate requirements.
- Its certificate is saved as `ca.crt` in a new directory.

Before this, record the old CA's fingerprint from the `ca.crt` that signed the deployed `tls.crt`. Afterward, work with an Owner to add the new CA to the tunnel.